**What is kept after dictating on a Claude for Work account?**

*Claude for Work user here. After I dictate a prompt in the mobile app, what gets stored: audio, text, both?*

The text is kept and the audio is not. Dictation is the Claude mobile apps feature that turns a spoken prompt into text. For Anthropic's commercial products, such as Claude for Work and the Anthropic API, Anthropic deletes your audio recording after converting the speech to text. The text of your chat, however, is retained in accordance with Anthropic's retention periods, so deleting the recording does not remove what you said from the chat. Consumer products (Claude Free, Pro and Max, and Claude Code used with those accounts) are covered separately in Anthropic's Privacy Center.